Generic-looking interfaces, which users describe as the "AI slop" aesthetic, took more prompting to prevent on models before Claude Opus 4.8. Anthropic's recommendation for those models was a longer snippet found in the frontend-design skill. A smaller amount of guidance is enough for Claude Opus 4.8, which produces creative and distinctive front ends from a more minimal prompt.